**Running the same agent design on AWS, Google Cloud, or Foundry**

A team that serves Claude through a cloud provider may wonder whether it can update tools and instructions mid-conversation while keeping Claude's earlier thinking valid. Microsoft Foundry supports this as stable. So do Claude Models on Google Cloud, in both the Google managed and the Anthropic managed form, along with Claude Platform on AWS, Amazon Bedrock including bedrock-runtime, and the Claude API itself. The technique is to append each update and never edit what was sent, although tool additions and removals also need their beta header. It belongs to preserved thinking and holds for models that have it, `claude-sonnet-5-6` among them.